**Side-by-side comparison: a plain turn and a tool turn in a Claude support chatbot**

Two customer messages can take different routes through `process_user_input`, the Python method that handles input in Anthropic's insurance chatbot example (model `claude-opus-5-6`). One asks for business hours, and Claude answers in text. The other supplies vehicle and driver details, and Claude requests the client-side tool `get_quote`, which the application runs.

Both routes share an opening. The message is recorded, the full history goes to the API through the helper `generate_message`, and a failure ends the turn with an error string:

```python
self.session_state.messages.append({"role": "user", "content": user_input})

response_message = self.generate_message(
    messages=self.session_state.messages,
    max_tokens=2048,
)

if "error" in response_message:
    return f"An error occurred: {response_message['error']}"

if response_message.content[-1].type == "tool_use":
    ...
```

The final condition, on the type of the last content block, decides the route.

| | Business hours question | Quote request |
|---|---|---|
| Last block of the first response | Not `"tool_use"` | `"tool_use"` |
| Local work | None | Runs the tool in `tool_use.name` with `tool_use.input` |
| API calls | One | Two |
| Appended before the reply | The customer's message | The customer's message, Claude's full `content` as an assistant message, then the tool result |
| Origin of the reply | First block with `type == "text"` in the first response | First block with `type == "text"` in the follow-up response |

On either route, the chosen block's `.text` is saved as an assistant message and returned. If the response being searched has no text block, the method raises "An error occurred: Unexpected response type". The quote route is limited to one tool round per customer message, so a tool request in the follow-up response is never executed.